**Q: Bloomberg Law plugin for Claude: anything beyond search?**

Three more capabilities are named in its Claude marketplace listing. First, the Bloomberg Law plugin lets users retrieve docket details and filing information, a docket being the court's record of a case. Second, users can monitor matters with alerts and tracks, the two monitoring features that the listing names. Third, the plugin can surface litigation insights. These sit alongside search across cases, parties, courts, judges, filings, and keywords, and they come from connecting Claude to Bloomberg Law MCP and its federal and state court dockets.